**Q: Checking something: if I want my first-version agent to put a draft ticket into another system, launch-your-agent sets it up to ask permission first, right?**

Right, when it writes into that system at all. The launch-your-agent interview guide maps a draft inside another system, such as a PR, a ticket, an email draft or a CRM note, to an MCP write tool that is gated `always_ask` in v0, the first version. `always_ask` is the Claude Managed Agents permission policy that requires confirmation before the tool runs. The other option is draft-text-only output, where the agent just produces the text. For anything a human must review before it goes anywhere, the guide keeps the agent draft-only and places the review step in your own interface.